**The `sub` in my Google identity token is just a long number. Is that a bug? I expected the service account name, and I don't know what to put in my Anthropic rule.**

That number is correct. In a Google identity token, `sub` is the Google service account's opaque numeric unique ID, and the human-readable address lives in `email`. For Claude API Workload Identity Federation, match on both:

```json
"claims": {
  "sub": "104892101234567890123",
  "email": "inference-worker@my-project.iam.gserviceaccount.com"
}
```

Google never reuses the unique ID, so pinning `sub` protects the rule if the account is deleted and another is later created with the same email. Look up the ID with `gcloud iam service-accounts describe inference-worker@my-project.iam.gserviceaccount.com --format='value(uniqueId)'`.